**`name`, `description`, `instructions` and `href`**

`name`, `description`, `instructions` and `href` are descriptive fields in the Claude Compliance API's response to `GET /v1/compliance/apps/projects/{project_id}`. The first three are strings: the project's name, its description, and its custom instructions or prompt. `href` is a URL to view the project in claude.ai, and it can be null.

```json
{
  "name": "Q3 Product Launch",
  "description": "Planning and research for the Q3 launch",
  "instructions": "Focus on concise, actionable answers.",
  "href": "https://claude.ai/project/3c9d2e1f-7a6b-4c58-9d3e-2f1a7b6c5d48"
}
```